Memory notes can contain invisible characters or tags made to look like Claude Code's own markup. Since release 2.1.284 on September 28, 2026, Claude Code neutralizes both before the text gets to Claude, whether they appear in `MEMORY.md` or in a memory note that is being recalled. The improvement was made to auto-memory loading.